Provisioning the full architecture for Claude Gateway on Google Cloud takes a two-pass apply in the reference example from the anthropics/claude-code repository. Readers who need the details of those two passes are pointed to `terraform/README.md`. The files that do the provisioning are in the `terraform/` directory under `examples/gateway/gcp`, and they form part of a working example for adaptation, not a supported production deployment.